**Timeline of the Example Lifestyle Restrictions in the NIH-FDA Protocol Template**

Section 5.3 Lifestyle Considerations of the NIH-FDA template for Phase 2 and 3 clinical trial protocols offers sample restrictions that writers customize for their own trial. The template is an asset of the clinical-trial-protocol skill in Anthropic's anthropics/healthcare repository. Here the samples are arranged by when each applies; bracketed values are placeholders for the writer to fill.

**[X days] before the study intervention starts.** Participants stop consuming red wine, Seville oranges, grapefruit and grapefruit juice. The writer may add pomelos, exotic citrus fruits, grapefruit hybrids or fruit juices.

**24 hours before the start of each dosing session.** Abstention from alcohol begins.

**[x hours] before the start of each dosing session.** Products containing caffeine or xanthine are off limits from this point. Coffee, tea, cola drinks and chocolate are the listed examples.

**While in the clinical unit.** Participants who use tobacco may not use nicotine-containing products, and the ban covers nicotine patches.

**[x hours] before each blood collection for clinical laboratory tests.** Strenuous exercise is avoided. Light recreational activities, such as watching television or reading, remain permitted.

**After collection of the final pharmacokinetic (PK) and/or pharmacodynamic sample.** The alcohol restriction and the caffeine or xanthine restriction both run until this point.

**After the final dose.** The restriction on red wine, Seville oranges and grapefruit lasts until then.

One request is tied to no particular event: during the study, participants are asked to minimize interactions with household contacts who may be immunocompromised. Of the lead times in the sample text, only the 24 hours for alcohol is given as a number.